A laundromat chain's app answers simple questions on Claude Sonnet 5 with reasoning switched off, while its refund flow on Claude Opus 5 compels the model to call a lookup function. The developer wants both on Claude Opus 5.6.

Neither trick survives. On Claude Opus 5.6, thinking can't be disabled and a tool call can't be forced. Requests should omit `thinking` or set its type to `"adaptive"`; to get less thinking, lower the effort level. For tools, `tool_choice` takes the type `auto` (the default) or `none`, and the refund flow asks for the lookup in the prompt. The default effort is also lower than on either earlier model.

Costs move in opposite directions. Claude Opus 5.6 costs less per token than Claude Opus 5, but its input and output prices are higher than those of Claude Sonnet 5.